Marta leads engineering at a logistics company with nine product teams. The rules for naming API routes live in a wiki page, two slide decks and the memory of one senior architect. Each team's Claude Code sessions follow whichever version an engineer happens to paste in.

Skills in Claude Code fit this problem, because they make an organization's institutional knowledge operational. A skill is a folder holding a `SKILL.md` file, with frontmatter that says when it triggers and a body that says what to do. Moving the convention into one gives Marta four properties. The instructions are explicit, so they no longer depend on the architect's memory. They are version controlled. They apply broadly, whether shipped in a repo at `.claude/skills/<name>/` or organization-wide through a plugin. When the naming policy changes, the skill is updated centrally instead of in nine separate copies.